Pasting the same Markdown criteria inline into each new session is unnecessary on Claude Managed Agents (beta). When many sessions are graded by one rubric, each `user.define_outcome` event (the event that sets a graded goal) can point to a stored copy. The Python entry looks like this:

```python
"rubric": {"type": "file", "file_id": rubric.id}
```

Here `rubric.id` identifies a file that was uploaded only once and is reused across sessions. The SDK call that performs that upload is `client.files.upload(...)`.